Elena writes software for a kiosk in a trade-show booth that runs on Linux. When a visitor presses a button, the kiosk should go live in a session with its sound and camera, show its screen, and greet everyone in text.

All four are actions the kiosk performs itself, so in the Zoom Video SDK for Linux each goes through a helper, the object that controls one feature. The Zoom plugin in anthropics/knowledge-work-plugins maps them this way: your own audio starts with `getAudioHelper()->startAudio()`, your own video with `getVideoHelper()->startVideo()`, your screen share with `getShareHelper()->startShare()`, and a chat message goes out with `getChatHelper()->sendChatToAll()`. With `sdk` as the `IZoomVideoSDK*`, Elena's button handler becomes:

```cpp
sdk->getAudioHelper()->startAudio();
sdk->getVideoHelper()->startVideo();
sdk->getShareHelper()->startShare();
sdk->getChatHelper()->sendChatToAll("Hello!");
```